"Use an Opus model" is the only constraint the product lead set for a patent-drawing caption tool on Microsoft Foundry (hosted on Azure). The tool must switch caption conventions during a long drafting chat, and the developer reaches for Claude Opus 5.6.

Switching conventions cleanly calls for mid-conversation system messages: `role: "system"` entries in the Messages API `messages` array that carry operator instructions without disturbing the cached prefix. On Microsoft Foundry (hosted on Azure), Claude Opus 5.6 is not among the models listed for them. The Opus choices are Claude Opus 5.5, Claude Opus 5 and Claude Opus 4.8. Claude Sonnet 5.6, Claude Sonnet 5.5 and Claude Haiku 5.5 complete the list of six.

The developer selects Claude Opus 5.5 and appends the system message right after a `user` turn. The top-level `system` field is the alternative on an unsupported model, though editing it invalidates the cache.